**sec-default's routing variables**

Claude Code's built-in `sec-default` mod pins a group of routing variables, defined in `hooks/policy/routing-variables.ts`, so that a person's plugin cannot set or unset them. The group decides where a model request goes and what signs it. It covers the base URLs, the provider switches, the proxy and certificate names, and the sign-in's sources. Two variables merged into the request's body are pinned along with them: `CLAUDE_CODE_EXTRA_BODY` and `CLAUDE_CODE_EXTRA_METADATA`.